**An unexpected 409 on reorganization day**

On the day a retail chain restructured its teams, Noor's script was removing several people from the company's Anthropic organization. One request returned HTTP status 409, which her error handling had never covered, and the script stopped.

That status is a known outcome of the Claude API's Remove User endpoint (`DELETE /v1/organizations/users/{user_id}`, a beta organization endpoint). The endpoint can fail with the error code `concurrent_membership_change`, returned with status 409. The code is found at `error.details.error_code` in the response body. Noor adds a Python branch that records the affected User ID so that she can follow up, and the loop moves on:

```python
details = body.get("error", {}).get("details") or {}
if status == 409 and details.get("error_code") == "concurrent_membership_change":
    needs_review.append(user_id)
```